Claude Platform on AWS serves the beta Create a Telemetry Destination endpoint, which registers an OpenTelemetry collector, at the `aws-external-anthropic` host for the chosen region. Requests are signed with curl's `--aws-sigv4` and `--user` options and carry a session token plus a workspace ID in headers.

```bash
curl https://aws-external-anthropic.$AWS_REGION.api.aws/v1/organizations/telemetry_destinations \
    -H 'Content-Type: application/json' \
    -H 'anthropic-version: 2026-10-21' \
    --aws-sigv4 "aws:amz:$AWS_REGION:aws-external-anthropic" \
    --user "$AWS_ACCESS_KEY_ID:$AWS_SECRET_ACCESS_KEY" \
    -H "x-amz-security-token: $AWS_SESSION_TOKEN" \
    -H "anthropic-workspace-id: $ANTHROPIC_AWS_WORKSPACE_ID" \
    -d '{
          "endpoint_url": "https://gateway.example.com",
          "workspaces": {
            "type": "all"
          }
        }'
```